`inputSchema` on a `betaZodTool` checks the shape of a tool input, not whether the input is finished. An input truncated by `max_tokens` may satisfy the Zod schema all the same. Code around a streaming beta tool runner in the Claude TypeScript SDK therefore inspects `stop_reason` on every turn that holds a `tool_use` block. Releases of `@anthropic-ai/sdk` before 0.121.0 execute such a turn's tools unless the loop is stopped.

```typescript
const hasToolUse = message.content.some((b) => b.type === "tool_use");
if (hasToolUse && message.stop_reason !== "tool_use" && message.stop_reason !== "pause_turn") {
  throw new Error(`tool input cut off by ${message.stop_reason}`);
}
```